**Giving a Claude Desktop extension an icon**

Adding an icon to a desktop extension packaged as an MCP Bundle (MCPB, a local MCP server zipped with its manifest) takes two steps: put the image in the bundle, then point to it from `manifest.json`. A bundle is not required to have one, though it is recommended. The image can live at a custom path that the developer specifies. Otherwise it goes in the root of the bundle under the name `icon.png`.